**Code review: JSON extraction service moving to Claude Opus 4.8**

The change points a service at Claude Opus 4.8 with adaptive thinking on Claude API version `2023-06-01`. These settings are under review:

```json
{
  "model": "claude-opus-4-8",
  "max_tokens": 8000,
  "thinking": {"type": "adaptive"},
  "top_p": 1,
  "top_k": 40
}
```

The author also plans to force JSON with a prefill, meaning a final `assistant` message that begins the answer, and to end the output with `stop_sequences`.

**Blocking: sampling values.** Both sampling lines produce a 400 error. On this API version, Claude 4.7 and later models, along with Claude Mythos Preview, take no `top_k`, a `temperature` of only 1, and a `top_p` of only 0.99. The description of `top_p` permits 0.99 or more, but Claude 4.7 and later models still refuse the value 1. Please delete both lines.

**Blocking: prefill.** Claude 4.6 and later models, Opus 4.8 among them, reject a request that ends with an `assistant` message, and so does Claude Mythos Preview. On other models, such as Claude Haiku 4.5, the API serves the prefilled request with thinking off, so prefill wouldn't give us reasoning there either.

**Suggested replacement.** Use `output_config.format`, which works with thinking. The text block then holds nothing but the JSON, and thinking is where Claude works out the answer.

**Not blocking: stop sequences.** The author asked whether Claude Opus 4.8 might write a stop sequence while reasoning and cut the response short. It won't end the response, because `stop_sequences` are matched only outside thinking.